**The gateway policy's `cli` or `code` key and the locks**

The `cli` or `code` key of a Claude apps gateway policy should carry a mirror of the `allowManaged*Only` locks, their allowlists, and the `parentSettingsBehavior: "merge"` opt-in, which lets launching apps pass parent settings to Claude Code. For most keys, a client signed in to the gateway prefers the gateway's remote managed settings to the OS policy and to the managed settings file. Administrators should leave the file deployed too, so that clients that don't connect are still covered.